For months, a freelance game developer named Tomasz has used Claude Code through a pay-as-you-go (PAYG) Claude Console account. He has just subscribed to an individual Claude Max plan and wants his terminal sessions to run on that subscription.

Since he is already logged in to Claude Code via Claude Console PAYG, he switches by running this command from within Claude Code:

```
/login
```

Someone starting from nothing takes three steps to connect Claude Code to a Pro, Max, or Ultra plan:

1. Make sure the Pro, Max, or Ultra subscription is active.
2. Install Claude Code.
3. When prompted during setup or first use, log in with the same credentials used for Claude.

Logging in with those Claude credentials is what links the subscription to Claude Code, Anthropic's coding tool for the terminal and supported IDEs.